**Retrying a refused code exchange without a new approval**

A customer who has just approved your app doesn't always have to repeat the approval when the code exchange fails. In the Claude Platform OAuth beta's linked billing, a refusal over your app's Claude Console setup leaves the authorization code usable for the rest of its 5-minute life. This refusal is `unauthorized_client`. Correct the setup and resubmit that code. Another refusal straight afterward may only mean that `auth.claude.com` hasn't received the saved change, which can take a few minutes, so pause and try again. Once the code has expired, a new approval from the customer is required.